A presentation specialist at an advisory firm finds a leftover "[Section name]" on one slide and a misspelled acquirer on another. He wants a fixed list of checks that would catch such errors earlier.

The Mapping Verification Checklist in `slide-templates.md`, from the pitch-deck skill of the Pitch Agent plugin in Anthropic's anthropics/financial-services GitHub repository, is run before formatting begins. Two of its four categories fit his cases.

Data Completeness has three items: every template placeholder has mapped source data, all source citations are recorded for footnotes, and no placeholder [brackets] remain unmapped.

Data Accuracy has four: figures match the original source documents exactly, years and time periods are correctly noted, company names are spelled correctly, and calculated values (consensus, projections, multiples) are verified.

The leftover bracket fails the first category and the misspelled name fails the second.